Will a latency change that helped on the current Claude model help equally on a different one? The first measurement is only an estimate for the second model. A measured latency search on a Claude API workload settles the question by testing: every set of changes is run on every surviving choice of model, effort and thinking, and a single table holds the outcomes. The sets are called combinations, and the surviving choices are the configurations carried forward.